To know which folder to exclude after security software on a Windows PC quarantines files in an analysis environment, an admin can read the error message, which names the affected folder. The same happens when the software holds the bundled launcher that starts sandboxed analysis processes. This is how the Claude Science desktop app points admins to the right exclusion. It's the old standalone app, accessible until December 16, 2026 (Enterprise until January 8, 2027); Claude Science now lives in Claude.